**Q: Opened Claude for the first time. How do I start a chat, and where are the extra options?**

Type your message into the Claude chat interface and click the submit button. That message is called a prompt, and submitting it starts the conversation with Claude.

For additional options and commands, you have two routes. One is clicking the "+" button in the lower left. The other is typing "/" (a forward slash). Either one lets you view the additional options and commands, so use whichever suits you. If all you want is to ask a question, you can skip both, type the question, and submit it.